**Q: I've shipped a few React Native apps with native wrappers, so I assume bumping Zoom's meeting package could change my JavaScript calls on a schedule separate from the native SDKs. Correct?**

Yes, that matches the warning in the Zoom plugin's React Native Meeting SDK architecture notes (anthropics/knowledge-work-plugins repository): "Wrapper updates can change JS signatures while native SDK versions evolve independently." The wrapper here is `@zoom/meetingsdk-react-native`, and a signature is the shape of a JavaScript call that your code makes. The native SDKs it wraps are MobileRTC on iOS and ZoomSDK on Android. Because the two move independently, a wrapper update can alter the calls in your app regardless of where the native versions stand, so recheck those calls when you upgrade the wrapper.